**The `computer` toolset or tool under ZDR and HIPAA readiness**

The computer use tool, sent as the `computer` toolset or tool on `/v1/messages`, is a client-side tool in the Claude Messages API. Its screenshots and files are captured and stored in your environment, not by Anthropic. It is fully eligible for HIPAA readiness and for zero data retention (Legacy ZDR and the beta Enterprise Frontier Safeguards ZDR). For a Covered Model, which otherwise requires 30-day retention, Legacy ZDR eligibility holds only if your organization qualifies to use that model under it.